**A colleague told me the MCP filesystem operations SEP already has an owner and a deadline. Is that right?**

Not according to the charter of the Model Context Protocol (MCP) Filesystems Working Group as last changed on 2026-10-27. It lists two active work items. One is the SEP (specification proposal) titled "Filesystem Operations for Resources". The other is taking up SEP-2571, Resource Submission for Agent Coordination, with its author. Both carry the status "Ideating". Neither has a target date, and the champion for each is marked TBD, so that version of the charter names no owner and no deadline for either item.